**Q: If the Claude Security config audit notices one undocumented option that turns off a security check all by itself, that becomes a finding, correct?**

No, although you will still hear about it. In the Configuration Interaction Audit of the Claude Security plugin for Claude Code, a finding about options that implicitly disable a security feature requires a minimal disabling set of size two or more. In other words, no single option's value alone may produce the effect; it has to take at least two together. An undocumented disable caused by one option falls outside the audit's scope. Claude is told to flag it to the user as a byproduct instead of listing it as a finding.